**Editing pass: correcting an internal wiki paragraph**

A platform team's wiki carried four sentences about Access Transparency, the feature that gives eligible Claude Platform customers an `anthropic_access` event on the Compliance API Activity Feed when Anthropic personnel view covered content. Each sentence needed a fix.

*Draft:* "Everything we send to `api.anthropic.com` is covered."
*Corrected:* Prompts, completions and data embedded directly in Claude API inputs are covered. The Message Batches API and the Files API share that hostname and are not covered, matching how zero data retention (ZDR) leaves them out.

*Draft:* "Claude Code is a separate product, so it is excluded."
*Corrected:* Claude Code is covered when it uses an API key, since its API traffic counts as Claude API traffic.

*Draft:* "Trying a prompt in the Console or in a Claude app is equivalent to calling the API."
*Corrected:* The Playground in the Claude Console is not covered. Claude for Enterprise (claude.ai seats) and Claude for Work are not covered either. Claude Free, Pro, Max and Ultra are consumer plans and are not eligible.

*Draft:* "Coverage began the instant the feature was enabled and includes our older messages."
*Corrected:* There might be a gap of up to 2 hours between enablement, for an organization or a workspace, and content being covered. Messages written earlier carry no guarantee. If they are still inside the retention window, access to them might generate events, but Anthropic does not promise it. The enablement date marks where reliable coverage starts.

The team also added a line for readers of the feed: the absence of an event says nothing about batch jobs, uploaded files, Playground sessions or content that predates enablement.